# Questions and answers: the CLI process and the model in the Python Agent SDK

The Python Agent SDK communicates with a Claude Code CLI process, and `ClaudeAgentOptions` has fields that shape how that process is run.

**Can I point the SDK at a particular Claude Code executable?**
Yes. Give `cli_path` a string or `Path` for the executable. It is `None` when not set.

**How do I choose the directory the agent works in?**
Set `cwd`, which also takes a string or `Path` and defaults to `None`.

**Must settings live in a file?**
No. The `settings` option, `None` by default, accepts an inline JSON string as well as a path to a settings file.

**What if I need to pass an additional CLI argument?**
Use `extra_args`, typed `dict[str, str | None]` and empty by default. Its entries go directly to the CLI.

**How large can one message from the CLI be?**
Up to 1,048,576 characters when `max_buffer_size` is `None`, its default. Setting an integer changes the limit. Any single message that exceeds the limit raises `CLIJSONDecodeError`.

**How do I name the model?**
`model` takes either form: a Claude model alias or a full model name. Its default is `None`.

**What covers a failure of the primary model?**
`fallback_model` names the model to use in that case. More than one can be given as a comma-separated list, and the default is `None`.

**Where are beta features switched on?**
In `betas`, a list of `SdkBeta` values that starts as `[]`.

```python
from claude_agent_sdk import ClaudeAgentOptions

options = ClaudeAgentOptions(
    cwd="/home/dev/project",
    cli_path="/usr/local/bin/claude",
    settings="/home/dev/agent-settings.json",
    max_buffer_size=2_097_152,
)
```